After a batch of launch posts has been sent to HubSpot, a food truck operator wants proof that every one landed in the queue, plus a link where she can see them herself.

The canva-creator skill in Anthropic's small-business plugin includes a verification step in its HubSpot staging reference. Once all posts are staged, Claude is to query the scheduled posts for that campaign:

```
GET /marketing/v3/social/posts?status=SCHEDULED&campaignId=<campaign_id>
```

The results are shown in a table with four columns: date, channel, the first 60 characters of the caption, and status. Claude also provides the direct HubSpot campaign URL, which follows this pattern:

```
https://app.hubspot.com/content/{portalId}/social/campaigns/{campaign_id}
```

She can compare the table with her plan and open the link to view the campaign in HubSpot.